**Secret masking for Server Card and `server.json` imports in MCP Inspector v2**

Importing a server into MCP Inspector v2 from a Server Card or a pasted `server.json` honors the secrets that the remote declares. A header or URL variable declared secret becomes a masked field, and its value is also masked in the URL and header preview. In the CLI, a value that the card declares secret is masked in `--server-card` input errors and in the error envelope of any later failure, wherever it sits in the URL. The output of a successful method is not masked.